**Q: If I ask Claude partway through an RFQ where it needs my sign-off, what kind of answer is the rfq-to-quote skill supposed to give me?**

A full one. The `rfq-to-quote` skill in Claude for Manufacturing tells Claude to reply with its gate table, listing each of the four approval gates, the step it falls at and what the estimator does there. The skill calls the answer "All four gates are still with the estimator" true but says it "tells them nothing." Whenever the chain stops, Claude is also told to name the gate and the step where it stopped. What a yes at a gate does and does not cover is defined in `../../shared/approval-gates.md`.